An admin who wants Team plan members to have chat and Claude Cowork in a single conversation goes to Organization settings > Capabilities. The control there that enables Unified Claude is labeled "Chat and Cowork unified." Anthropic's changelog, which announced Unified Claude as generally available on Claude Team plans, points admins to that location and names the setting in those words.